A piano tuner's scheduling assistant receives a request from Claude to run `book_visit`, and the required date is absent. Two developers disagree. One wants to edit the setup and start over, while the other wants to carry on and explain the mistake.

The Claude API allows both responses to an invalid tool call. The first is to send the request again with more-detailed `description` values in the tool definitions, and this is the best approach during development. The second is to continue the conversation by answering Claude's `tool_use` block with a `tool_result` that reports the error:

```json
{
  "role": "user",
  "content": [
    {
      "type": "tool_result",
      "tool_use_id": "toolu_01",
      "content": "Error: Missing required 'date' parameter",
      "is_error": true
    }
  ]
}
```

On the second route, a new call to the tool may follow, so the loop needs a retry limit.